**Review docs, not PRDs, for risk calibration**

What a lawyer worried about on a past launch is written in the launch review doc, while the PRD only explains what the feature does. Learning how a particular company separates blockers from routine launches depends on the lawyer's concerns, so Claude is instructed to read the review docs and not substitute PRDs for them. This instruction is one of the failure-mode warnings in cold-start-interview, the setup skill of the Product Counsel Plugin (product-legal) that Anthropic publishes in its claude-for-legal GitHub repository.